The Console work is finished, and Anselm, a data engineer, has a note from his admin listing several IDs. He needs to know which workflow fields they belong in so that the action logs in without a stored key.

Claude Code Action uses Workload Identity Federation, the exchange of a GitHub OIDC token for a short-lived Anthropic access token, when the step receives the federation inputs:

```yaml
- uses: anthropics/claude-code-action@v1
  with:
    anthropic_federation_rule_id: fdrl_xxxxxxxxxxxx
    anthropic_organization_id: 00000000-0000-0000-0000-000000000000
    anthropic_service_account_id: svac_xxxxxxxxxxxx
    # Optional when the federation rule targets a single workspace:
    anthropic_workspace_id: wrkspc_xxxxxxxxxxxx
```

The `fdrl_...` value goes in `anthropic_federation_rule_id`, the organization's ID in `anthropic_organization_id`, and the `svac_...` value in `anthropic_service_account_id`. The fourth input, `anthropic_workspace_id`, takes a `wrkspc_...` value. Anselm can leave it out if his admin's federation rule targets a single workspace.